A wedding photographer keeps returning to another studio's portfolio site because she loves how it looks. She struggles to put the layout into words, and she wants her own site to have a similar feel while still reflecting her taste.

Lovable, the app building platform in the Claude Marketplace, has a route that starts from a picture. Its listing calls this building from inspiration. The photographer takes a screenshot of the app or website she likes and uploads it to Lovable. Lovable then builds something inspired by the screenshot, which she can tailor to her preferences. The wording matters: the result is described as inspired by the original, and it serves as a starting point for her own changes. Because Lovable creates and iterates with users through conversation, she can go on adjusting the site after that first build.